The office manager of a roofing company adds an email tool for seasonal offers, then wonders whether she needs something separate for appointments and billing in GoHighLevel. According to its listing in the Claude marketplace, the Email Marketing for GoHighLevel plugin already reaches beyond email. The listing states: "You get all MakeBox tools for GoHighLevel, not only email campaigns." It puts the total at more than 700 actions, covering contacts, conversations, calendars, deals, workflows, invoices, social posts, AI agents and more. Calendars and invoices, the two areas she cares about, both appear in that list. For work outside email campaigns, the plugin includes a skill named more-gohighlevel-tools, which reads or changes other parts of GoHighLevel and shows everything MakeBox can do there.